Direct HTTP calls to the Claude Enterprise project tag endpoints each have to carry a beta header, because project tags are in beta. Callers using the SDK or the `ant` CLI skip this step, since those tools add the header automatically, though they should be on the latest release. The value that the header must contain on every such request is `ce-project-tags-2026-10-09`.